**Sending Messages API and Managed Agents traces to a destination**

To receive traces of Claude's Messages API and Managed Agents activity at a destination, an organization on the Claude API registers it in the Console or with the Admin API. An organization on Claude Platform on AWS uses the Console or Amazon's gateway with SigV4 and IAM. The beta feature delivering these traces is OpenTelemetry API spans. Applications on Microsoft Foundry, Vertex AI or Amazon Bedrock cannot use it and are limited to SDK spans, emitted in the application and also in beta.